**My custom skill uploaded to Claude with no errors. Am I done?**

Not quite. After uploading a custom skill, test it with a few different prompts to make sure it works as expected. A clean upload doesn't show whether Claude picks the skill at the right moment or produces what you intended.

For a brand guidelines skill, you could try one explicit prompt, such as "Use my brand guidelines skill to create a presentation," and then a couple of naturally worded requests that don't name the skill. If Claude doesn't use it, confirm it's toggled on in Customize > Skills, check that the description explains when it should be used, and make sure the instructions are clear and well-structured.